**0.925 versus 0.345**

Two recent items can end far apart in rank. In one invented illustration, a brand guidelines document scores 0.925 and a Gong sales-call transcript scores 0.345, though both receive 1.0 for recency and 0.7 for specificity. The gap comes from explicitness (1.0 against 0.2), authority (1.0 against 0.4), consistency (0.7 against 0.4) and the category trust weight, which is 1.0 for the AUTHORITATIVE document and 0.6 for the CONVERSATIONAL transcript. These figures use default weights and come from the ranking reference of discover-brand, a skill in the Brand Voice plugin that Tribe AI built for Claude Cowork.